Two small annoyances slow down Wen, who maintains a shared TypeScript library at a travel startup. His logging helper takes SDK errors as arguments, and he has written his own look-alike interfaces to annotate them. His build script also prints dependency versions by opening files through hard-coded paths.

Version 1.19.0 (2026-12-09) of the Anthropic TypeScript SDK addressed both. It added support for using the client's error classes as types, so the helper's parameters can be annotated with the SDK's own error classes and the look-alike interfaces can go. It also added support for importing `package.json` from each package, so the build script can import that file in place of following a hand-written path.

Wen sets his library's SDK dependency to 1.19.0 or later before removing either workaround.